**Reference card: a vault around a session (Claude Managed Agents, Java)**

*Purpose.* A vault holds credentials for MCP servers. An agent declares which server it uses without any authentication, and the vault supplies the secret at the session level, so OAuth access tokens never appear on the agent object. All calls below belong to the Java SDK's beta namespace.

*Step 1: create.* `client.beta().vaults().create(...)` accepts a `VaultCreateParams` with a `displayName` and `metadata`. The result's `id()` has the form `vlt_01ABC...`.

```java
var vault = client.beta().vaults().create(VaultCreateParams.builder()
    .displayName("Alice")
    .metadata(VaultCreateParams.Metadata.builder()
        .putAdditionalProperty("external_user_id", JsonValue.from("usr_abc123"))
        .build())
    .build());
```

*Step 2: fill.* Add a credential for the MCP server's URL with `client.beta().vaults().credentials().create(vault.id(), params)`, where `params` is a `CredentialCreateParams`.

*Step 3: attach.* Name the vault when the session starts. The agent and the environment already exist at this point; agents are persistent, so they are created once during setup and referenced by ID.

```java
var session = client.beta().sessions().create(SessionCreateParams.builder()
    .agent(agent.id())
    .environmentId(environment.id())
    .asyncTools(BetaManagedAgentsSessionAsyncToolsEnabledParams.builder().build())
    .addVaultId(vault.id())
    .build());
```

*Step 4: archive.* To archive the vault, pass the ID from step 1 to a single method:

```java
client.beta().vaults().archive(vault.id());
```

*What to remember about order.* The vault comes before its credential, since the credential call needs the vault's ID, and the session that attaches the vault comes after both.